Imagine a Claude agent that troubleshoots equipment: each request includes the whole service manual, photos arrive at full size, and long diagnostic output from tools stays in the context turn after turn. All three habits put bulky content into the model's context. A cost profile made by reading the code notes the inlined manual under reference material, the photos (and any PDFs or large files) under media, and the piled-up tool results and turn depth under loop.